# Design note: an internal console for Claude API keys

This note covers a small tool that shows administrators an organization's Claude API keys and reports the outcome of changes. Each key is rendered from an `APIKey` object, the object that the Disable API Key endpoint returns.

**Key label.** The console displays `partial_key_hint`, a partially redacted hint such as `sk-ant-api03-R2D...igAA`. Because the field may be `null`, the label falls back to the key's `name` and `id`.

**Dates.** Both `created_at` and `expires_at` are RFC 3339 datetime strings, for example `2024-10-30T23:58:27.427722Z`, so one parser serves both. A `null` in `expires_at` is meaningful: the key never expires. The console prints "Never" for it and does not treat it as missing data.

**Status badge.** There is one badge for each value of `status`: `"active"`, `"archived"`, `"expired"` and `"inactive"`. A key switched off with the Disable API Key endpoint appears as `"inactive"`.

**Failure messages.** The error code `api_key_requester_unconfirmed` (HTTP 403) is returned when the API cannot confirm that a request came from the caller's organization. A single "nothing changed" message would be wrong for some operations, so the console words it by action:

| Action attempted | Message shown |
|---|---|
| Update an API key | The key is unchanged. |
| Archive a service account | The service account is archived, but some of its API keys are not. |
| Remove a user | The user is still a member. They may be signed out, and some of their API keys may be turned off. |

Each message comes with a retry button, since sending the same request again after this error is safe.